Eighteen tools appear under the "Tools" heading of one Claude marketplace listing for real-time web search and extraction. Five of them fall outside the crawl and agent groups:

- `nimble_search`
- `nimble_extract`
- `nimble_extract_async`
- `nimble_map`
- `nimble_task_results`

All 18 belong to the Nimble connector, which users can add to Claude from its page on claude.com.